**I remember tool use going GA as part of the Claude 3.5 Sonnet launch on June 20, 2024. Is that right?**

Only the model's date is right. The two were separate releases on different dates. Tool use became generally available (GA) on May 30, 2024, and Claude 3.5 Sonnet became generally available on June 20, 2024, three weeks later.

This mix-up appeared in the recorded run of the Claude Cookbook's Retrieval Augmented Generation guide (July 2, 2024). A generated answer gave June 20, 2024 for both releases, and the judge model, Claude 3.5 Sonnet, marked it incorrect as a critical factual error.